**Q: Claude Managed Agents: where do I set the location that model inference runs in? Per agent or per session?**

Both levels are supported. The setting is `inference_geo`, and it controls where model inference runs for the agent. When you create the agent, place `inference_geo` inside the `model` object to pin the inference geo. If one particular session should run somewhere else, you can override the value for that single session.

This control has been available for Claude Managed Agents since August 7, 2026. The available geos and their pricing are listed on the Claude Platform's Data residency page, so check there for valid values.